**Hadrius and the Claude Compliance API**

Hadrius is agentic compliance infrastructure for SEC- and FINRA-regulated firms. Its integration with Anthropic's Claude Compliance API captures Claude conversations and activity into a compliant books-and-records archive with automated surveillance. Advisers and broker-dealers can therefore adopt Claude while meeting their recordkeeping and supervision obligations. The Compliance API is available to Claude Enterprise plans and Claude Platform customers, but conversation content is not available through it for Claude Platform.